**Top-level `search_result` content: where it fits**

Top-level `search_result` content means citable text blocks, each labeled with a source and title, placed directly in a user message of a Claude Messages API request. It suits four situations:

- Content pre-fetched from your own search infrastructure
- Cached search results from previous queries
- Content from external search services
- Testing and development

The alternative, returning `search_result` blocks from a custom tool, serves dynamic RAG (Retrieval-Augmented Generation) applications in which tools fetch content at runtime. Managed Agents supports only that tool-result form.